DejaVu Sans for running body text and DejaVu Serif Bold for headers is the font pairing that one theme in Anthropic's theme-factory skill prescribes. That theme is Botanical Garden, the fresh and organic option whose definition file, `skills/theme-factory/themes/botanical-garden.md`, sits in the anthropics/skills repository on GitHub and lists both typefaces under its Typography heading.